**Q: I'm new to analytics. Our company keeps its tables in Snowflake and people keep asking for numbers in Slack. Is Claude Tag meant for a team like ours?**

Yes. Claude Tag's data-question use case is aimed at teams who answer questions from a data warehouse. A data warehouse is the database where your analytics tables live, and Snowflake and BigQuery are both examples.

What Claude Tag does for such a team is take a question asked in Slack and turn it into a query and a chart. Someone writes a message to `@Claude` in the channel where the metrics get discussed, Claude queries the warehouse, and a chart with a short answer lands in the thread. For those queries to run, the channel must have a data warehouse connection.